**`MCPClient.close()` in the Kotlin MCP client**

`close()` is the cleanup method of `MCPClient`, the class at the center of the Kotlin client in the Model Context Protocol (MCP) "Build an MCP client" tutorial. The class implements `AutoCloseable` and overrides this method with three steps in order. First it calls `mcp.close()` on the MCP client inside `runBlocking`. Next, `serverProcess?.destroy()` stops the server process. Last, `anthropic.close()` closes the Anthropic Java SDK client.

```kotlin
override fun close() {
    runBlocking {
        mcp.close()
    }
    serverProcess?.destroy()
    anthropic.close()
}
```